**Q: We've built chat support agents for years and mostly track latency as one dashboard number among many. How does Delight.ai think about it for voice agents?**

Clara Park of Sendbird's AI/ML team told Anthropic that voice is another push for Delight.ai, alongside Zero-Touch Improvement (agents improving without a human in the loop) and memory. Her view is that voice changes the role of latency: there, "latency isn't just a metric, it's the product." The reason she gave is that a small delay breaks the feeling of a real conversation.